Several turns into a cached conversation, tool search may surface a tool that wasn't in the initial system prompt. The existing prompt cache entry survives that event in the Claude API. For such a request, the `cache_control` breakpoints should be on tools that load from the start, such as a tool search tool that isn't itself deferred, and not on the ones loaded on demand. The on-demand tools are those whose definitions set `defer_loading: true`, a setting that preserves the cache.